**Adding BioRender for a whole Claude Team or Enterprise organization**

*I'm the owner of our Claude Team organization and the scientists keep asking for BioRender. Where do I switch it on?*

As an Organization Owner on a Claude Team or Enterprise plan, you add the BioRender connector from your organization's settings:

1. Go to Organization settings > Connectors.
2. Use the Add button to browse all available connectors.
3. Find BioRender and add it for your team.

The connector lets Claude search BioRender's scientific templates, find a user's BioRender files and draft figures. Your scientists still need active BioRender accounts, and users must log in with their BioRender credentials to authenticate the connection. No additional licensing or setup fees are required for access.